`fileId` in Java, `fileID` in PHP and `FileID` in C# and Go are the spellings of `file_id`, the identifier of a file. In Claude Managed Agents (beta), mounting an upload creates a new one that references the instance of the file inside the session, separate from the ID the upload returned. Session copies of this kind are excluded from Files API storage limits.